**Admin control of "Automatically approve" on Team and Enterprise**

"Automatically approve," the Auto mode of Claude Cowork, is under admin control on Team and Enterprise plans. The admin decides whether the mode is available to the organization and whether new tasks start in it. When it is turned off, it doesn't appear in the mode selector. An organization may also require per-task approval for write-capable connector tools, so a member's "Always allow" preferences may not apply.